**Q: Sisense MCP answers come back as text only, no charts. Why?**

The likely cause is a missing admin setting. Before people use the Sisense MCP connector with Claude, an admin has to add this entry to Sisense's CORS allowed origins:

```
https://*.claudemcpcontent.com
```

Without it, charts and dashboards don't render in the conversation, and users receive text only. Sisense's listing in the Claude marketplace presents this as the one setting that admins should handle first, so ask whoever administers your Sisense instance whether that origin is on the allowed list.